Read access to the organization-wide audit log on Claude Platform on AWS can come with a managed IAM policy even when nobody granted it by name. The log is the Activity Feed of the Compliance API, which becomes readable only after the organization sets that API up. The action that authorizes reading it is `ListComplianceActivities`, and it is included in any managed policy built with the `List*` wildcard.